Code that holds off on answering tool calls until a session turns idle can leave a call unanswered. Claude Managed Agents (beta) sessions do not always go idle when they need input. The trigger for your reply should be the arrival of the call's event. This matters under two conditions, each of which can keep the status at `running`: the session uses async tools, or workflow runs are open.